`sandbox_egress_restricted` is an error code that the Claude API's Delete Workspace Member endpoint can return, and it comes with HTTP status 403. The code is the value of `error.details.error_code` in the response body. It is not the only way the call can fail: Delete Workspace Member, which removes a user from a workspace, can also return the general HTTP errors that apply to any Claude API method.